`system`, the top-level field of a Claude Messages API request, places instructions ahead of every message in the conversation. That position works well for prompt caching, since the system prompt belongs to the stable prefix that later turns read from cache. The same position makes it a poor fit for instructions discovered partway through a session: an edit alters the very beginning of the prompt and invalidates the cache for all that follows. On supported models, appending a `{"role": "system"}` entry to `messages`, called a mid-conversation system message, avoids the edit.